Kwame administers a build cluster where a Rust job calls the Claude API every night. The platform hands each job an identity token in a file, and he wants the job to sign in with it instead of a pasted key. The Anthropic Rust SDK supports this as a workload identity (`credentials::WorkloadIdentity`), the second step of the credential search that the builder's `build` method runs when `ANTHROPIC_API_KEY` and `ANTHROPIC_AUTH_TOKEN` are both unset.

The step applies only if three things are set: `ANTHROPIC_FEDERATION_RULE_ID`, `ANTHROPIC_ORGANIZATION_ID`, and either `ANTHROPIC_IDENTITY_TOKEN_FILE` or `ANTHROPIC_IDENTITY_TOKEN`.

```sh
export ANTHROPIC_FEDERATION_RULE_ID="<rule id>"
export ANTHROPIC_ORGANIZATION_ID="<organization id>"
export ANTHROPIC_IDENTITY_TOKEN_FILE="/path/to/token"
```

Kwame leaves `ANTHROPIC_PROFILE` unset, since a named profile comes first in the search. If a required variable is missing and there is no active profile, the requests that need a token fail.